**Web search in Claude and location**

Web search in the Claude apps may take the user's location into account when Claude responds to a request for localized results. The location is inferred from the user's IP address. This behavior is listed among the limitations of the feature, which lets supported models such as Opus 5.5, Sonnet 5.5 and Fable 5.1 pull current information from the live internet. Team and Enterprise workspaces have web search only after an Owner or Primary Owner enables it.